# Briefing for a new Claude Enterprise administrator: what was beta and what was not

Release status matters when an administrator decides what to build on. These six capabilities changed between December 8 and 10, 2026.

**Out of beta**

- *Centralized Management* (December 8). After a parent organization is enrolled and includes a Claude Enterprise organization, Admin API keys created at admin.claude.com work across all of its organizations. New keys from claude.ai or the Claude Console cover a single organization, and keys that already existed kept their access.
- *Security center* (December 9) left beta for Claude Enterprise organizations.

**In beta**

- *IP allowlist management* (December 9). The Admin API could read and replace the allowlist of a Claude Enterprise (claude.ai) organization or a Claude Console organization.
- *Connectors API* (December 9). This part of the Admin API let a Compliance Access Key with the `read:compliance_org_data` scope read connectors and connector requests. Approvals, denials, and blocks made by Enterprise Admin API keys are recorded in the Compliance API Activity Feed.
- *Microsoft Purview sensitivity labels, or MIP labels* (December 9). The Activity Feed started showing them for files that members upload to a chat or project. The file metadata and chat messages endpoints could return them for files in chats.
- *Project tags* (December 10). These tags classify an organization's usage and cost. The Admin API could list tag keys, add values to a key's list, and set tags on claude.ai projects. For organizations with access to project tags, the Usage and Cost Analytics API could break down usage and cost by project and project tag.